**Can a project switch which product it bills under partway through?**

*Our Enterprise analytics export has a `product` column for each project. If a team changes how they use a project over time, will that value flip from one day to the next?*

It won't. In the response of the Claude API's Get Project Usage endpoint (`GET /v1/organizations/analytics/projects`), the optional `product` field on each row names the product that the project's usage bills under for its whole life. The value is set when the project is created. The endpoint covers projects in the new projects experience, is available to organizations on a Claude Enterprise plan, and requires an API key with the `read:analytics` scope. Because the field is optional, some rows may not include it.